A tooling lead at a logistics firm put an `.npmrc` inside his team's Claude Code plugin to configure how npm fetches its packages. On colleagues' machines the file has no effect, and on slow connections the install sometimes fails after a minute.

Both symptoms follow from limits on Claude Code's automatic dependency install. The package manager runs in a separate folder that holds only a copy of the checked dependency list, so npm and Bun never read the plugin's `.npmrc`, `.env` or `bunfig.toml`. When the install succeeds, Claude Code moves the resulting `node_modules` into the plugin.

The install also has a 60-second timeout: Claude Code stops one that runs longer and treats it as failed. The plugin still loads, though parts needing the missing packages may not work. Dependencies the automatic install can't provide can be installed from a hook into `${CLAUDE_PLUGIN_DATA}`.